**Briefing: What Lusha's Claude Marketplace Listing Claims**

*Subject.* This briefing summarizes the claims made in the Claude marketplace listing for the Lusha plugin. The figures and descriptions below belong to that listing.

*The platform.* Lusha is presented as a sales intelligence platform and B2B database, where B2B stands for business-to-business. The listing gives its size as 300M+ verified contacts and names direct emails, phone numbers, mobile numbers and actionable buyer signals among its contents. Sales, marketing and RevOps (revenue operations) are the workflows in which the listing says Lusha is used, for prospecting, data enrichment and lead enrichment.

*The connection to Claude.* Users are invited to connect Lusha to Claude so that verified B2B data, contact data and company data are available to them without leaving their chat.

*Compliance.* The listing's statement on this subject is one sentence: "Backed by GDPR, CCPA, SOC 2 Type II, and ISO 27701 compliance."

*Recommended uses.* Four tasks are singled out as a fit for the plugin:

- Building prospect lists, meaning lists of potential customers.
- Researching accounts before a call.
- Qualifying inbound leads, meaning assessing potential customers who made contact first.
- Natural language prospecting inside Claude, meaning searches for potential customers phrased in everyday language.